A bug report lands on Rafael's desk. His Model Context Protocol (MCP) client read a server's published description, which listed one set of protocol versions. After connecting, it asked the server directly and got a different answer. His code has no rule for which to believe.

The published description is an MCP Server Card, a static metadata document read before connecting. The direct question is the `server/discover` RPC, MCP's live in-protocol discovery call. SEP-2127, the proposal created on 2026-01-21, notes that the two overlap in identity, endpoint and protocol-version metadata and says they SHOULD remain aligned. If they disagree, clients SHOULD prefer the live `server/discover` values.

Rafael's fix is to let the `server/discover` response override the card wherever the overlapping values differ. He can also tell the server's operator about the mismatch, since the card and the live response should match.